A trend over time calls for a line chart, a ranking calls for horizontal bars, and a comparison across categories calls for a bar chart that turns horizontal when the categories are many. Claude applies these pairings when a user asks for a visualization without naming a chart type, choosing from the data and the question and adding a short explanation of the choice. The pairings belong to the chart guide in create-viz, a skill of Anthropic's Data Analyst plugin in the knowledge-work-plugins repository.